# The economics of waiting: price, time and capacity in Message Batches

The Message Batches API exchanges immediacy for a lower price. You hand Claude Platform many Messages requests together, they run asynchronously, and all usage is billed at 50 percent less than standard API prices. The discount covers input tokens, output tokens and any special tokens. Extended output, the beta feature that allows up to 300,000 output tokens in a batch request, is billed at that same standard batch pricing.

Time is what you give up. Many batches complete well before the limit, but processing can take up to 24 hours. The duration depends on the size of the batch, current demand and your request volume, and a batch can expire without finishing. Long responses make the limit matter more: one 300,000-token response can take over an hour, so batches that use extended output should be planned around the 24-hour window.

Capacity is accounted for separately. The Batches API limits HTTP requests and also limits how many requests can be in need of processing. Using it leaves your Messages API rate limits unaffected, so bulk work does not draw on the allowance of synchronous traffic.

Prompt caching, which reuses content shared between requests and marked with `cache_control`, works in batches, and its discount can stack with the batch discount. It is the least predictable part of an estimate. Batch requests can be processed concurrently and in any order, so cache hits are best-effort. Users typically see hit rates from 30 percent to 98 percent, depending on their traffic patterns.